**How to turn on write tools for the Microsoft 365 connector in Claude (Team and Enterprise)**

The Microsoft 365 connector is read-only by default. It uses delegated permissions, which means Claude acts on behalf of each signed-in user and reaches only data that user may already view in Microsoft 365. Claude can send, create, or update content only after write tools are enabled.

1. **Check consent.** If the tenant consented before write tools or the Teams write tools launched, a Microsoft Entra Global Administrator must approve the updated permission set first.
2. **Set each tool.** Open Organization settings > Connectors, find "Microsoft 365," and pick Always allow, Needs approval, or Blocked for every write tool. A change applies as soon as it is saved. On Enterprise plans, custom roles let you enable write tools for just a subset of users.
3. **Look for tools that are blocked by default.** An organization that used the connector before write tools or the Teams write tools launched has some write tools blocked by default until at least December 9, 2026. Setting such a tool to Always allow or Needs approval turns it on right away. Changing the connector's default restriction to No restriction does not turn it on.
4. **Decide about Cowork.** Members can pick Always allow for write tools in Cowork only when the organization setting Allow "Always allow" for connector tools is on, and it starts off. For the 11 Outlook, Calendar, and Teams tools under Anthropic's approval limit (sending email or Teams messages, changing or responding to calendar events, setting automatic replies), you must also set the individual tool to Always allow.
5. **Test.** Ask Claude for something low-risk, such as "Draft an email to myself, but don't send it," to confirm that write tools are active.